**We want to run self-hosted environments with Claude Managed Agents. Which class is the worker, and where do I import it from? Our teams use three languages.**

The self-hosted worker class in Managed Agents (beta) is `EnvironmentWorker`, and it carries that name in the Python, TypeScript and Go SDKs. Only its location differs. Python developers import it from `anthropic.lib.environments`:

```python
from anthropic.lib.environments import EnvironmentWorker
```

In TypeScript it comes from `@anthropic-ai/sdk/helpers/beta/environments`. In Go, it lives in `anthropic-sdk-go/v2/lib/environments`. Watch the path shapes when moving between languages: Python and Go both use a `lib` location, while TypeScript places the class under `helpers/beta`.